Claude has commented on a hard-coded timeout in Leila's pull request. The value is deliberate, she isn't going to change it, and she wants the comment out of her list of open items.

With Code Review, Claude's managed review service for GitHub pull requests, a finding is cleared either by pushing a fix or by resolving its thread. To dismiss this one without touching the code, Leila resolves the comment thread herself on GitHub.

One exception applies. If her pull request shows a check named **Claude Approvals**, that check may not count her resolve. Claude Approvals is the feature whose repository policy file can use a review's result to decide who has to approve. Before she treats the finding as settled, Leila should look for a **Claude Approvals** check on the pull request.